Marcus, a data engineer, pasted his team's gateway address into his shell profile last week. The gateway, a service that forwards Claude Code's model requests to a provider, shows his traffic arriving. Yet Claude Code still stops him at his claude.ai subscription's usage limit, and he assumed the company was paying by now.

The cause is that he set `ANTHROPIC_BASE_URL` and nothing else. That variable points Claude Code at an LLM gateway, so his requests do pass through it. Without a gateway credential or company sign-in, however, it doesn't replace the subscription. His saved claude.ai login is still the active credential, so its limits and billing apply.

To change that, Marcus can activate a gateway credential variable or an `apiKeyHelper`. Requests then carry that credential, the subscription's limits stop applying to them, and they are billed per token to the owner of the credential the gateway forwards.